A game studio's administrator switched on automatic pull request fixes for the studio's GitHub repository on Monday. Ingrid, a gameplay programmer, has a pull request that has been open since last week. It has a red check, and the agent hasn't touched it. She wonders whether she has to close it and start over.

She doesn't. In a repository where PR Steward is set to **On**, the agent starts at any of these moments:

- A pull request is opened.
- A pull request is reopened.
- A draft is marked ready for review.
- A push arrives on an open pull request that PR Steward hasn't started on before.

Ingrid's next push is enough. PR Steward, which is in public beta on Claude's Team and Enterprise plans, still skips drafts, pull requests from forks, and ones opened by someone without write access. A bot's pull request follows stricter rules.